**Can `coworkEgressAllowedHosts` allow just port 8443 on an internal host, or is it all ports or nothing?**

It can name a port. Claude Desktop v1.26832.0 (2026-08-06) added optional `:port` suffixes for third-party (3P) deployments, for example `internal.corp.com:8443` or `*.corp.com:8443`, which restrict that entry to the named port. Entries without a port allow any port. An invalid entry is dropped on its own, with a warning in the logs.

Coverage was partial at release. The suffix applied to the sandbox's web fetch, while shell egress awaited an updated virtual machine image, and the Code tab treated a port-scoped entry as its bare host (any port). Later, v1.32352.0 (2026-08-17) extended the suffix to shell commands and package installs in Cowork sessions.